**Am I right that support agents join a Zoom cobrowse session through an iframe, without integrating the SDK the way the customer site does?**

Yes, in the setup that the Cobrowse get-started guide of the Zoom plugin for Claude describes. The two roles connect differently. The customer's website integrates the Zoom Cobrowse SDK, while agents connect by embedding an iframe that loads the agent portal hosted by Zoom.

Your agent page therefore mostly needs to hold the frame. The guide's example declares it with an empty `src` and fills that in once the agent's token has been fetched:

```html
<iframe
  id="agent-iframe"
  width="1024"
  height="768"
  src=""
  allow="autoplay *; camera *; microphone *; display-capture *; geolocation *;"
></iframe>
```